Suppose a Claude Managed Agents session is already underway and a developer wants to read its history, watch new activity arrive, and take part when needed. Taking part can mean writing to the agent, stopping what it is doing, or deciding on a tool call paused for approval. The `ant` CLI offers all of this in one terminal view that needs only the session's ID. The command is `ant beta:sessions connect`, as in `ant beta:sessions connect sesn_011CZkZAtmR3yMPDzynEDxu7`.